When the merchant agent from anthropics/commerce-agents stages changes on the Claude Agent SDK, the backend stamps them with a value the host supplies as `operator`. A project that keeps its own skills can point to that folder with `skills_dir` instead of using `../skills`. Alongside these two, the host can pass `config`, `session_id`, `merchant_id` and `max_turns`, as well as `backend`. All of them are arguments to `make_options` in `merchant_agent_sdk`.